The `code` key, the recommended block for Claude Code settings in a Claude apps gateway policy, needs Claude Code v2.1.296 or later on the gateway server. A gateway running an earlier version refuses to start when it finds the key. Two rules for deployments follow. Upgrade every replica before you add `code` to `gateway.yaml`, and rename `code` back to the legacy `cli` key before you roll the gateway back to an earlier version.